Android 8.0, known as Oreo, is the oldest Android version on which Anthropic's Claude app is supported. Any later release also qualifies. A person checking whether their phone can run Claude for Android can compare its Android version with that minimum, keeping in mind that an unsupported device or region can still keep the app out of their Play Store.